**Design note: installing the Anthropic SDK refusal-fallback middleware**

**Goal.** Turns that Claude Fable 5's safety classifiers refuse should be answered by Claude Opus 4.8, with the retry logic running in our Python client.

**Setup.** The middleware is configured once, with an ordered list of fallback models. A `BetaFallbackState` object is kept for the conversation, and calls to `client.beta.messages` are written as usual.

```python
from anthropic import Anthropic, BetaFallbackState, BetaRefusalFallbackMiddleware

client = Anthropic(
    middleware=[BetaRefusalFallbackMiddleware([{"model": "claude-opus-4-8"}])],
)
state = BetaFallbackState()

with state:
    message = client.beta.messages.create(
        model="claude-fable-5",
        max_tokens=1024,
        messages=[{"role": "user", "content": "Hello, Claude"}],
    )
print(f"served by: {message.model}")
```

**Work the middleware takes over.**

- A turn ending in `stop_reason: "refusal"` is resent to the next listed model, and further down the list if that one refuses too.
- The beta header `fallback-credit-2026-06-01` is attached to every request. The switch from Fable 5 to Opus 4.8 therefore gets cache-read billing, and our code never touches a fallback credit token.
- The `fallback` content blocks in conversation history are handled for us.
- The model that accepted the turn is stored in `BetaFallbackState`, so later turns stay pinned to it as long as we reuse the state.

**Consequences for our code.** If all entries refuse, no exception is raised. The caller receives the original refusal, so handlers must inspect `stop_reason` and cannot rely on `except`.

**Constraint.** This client must never send the server-side `fallbacks` parameter, since the middleware and that parameter are mutually exclusive. Any code path that needs server-side fallback gets a second `Anthropic()` instance built without the middleware.